The Claude API's Remove Workspace From Service Account endpoint (`DELETE /v1/organizations/service_accounts/{service_account_id}/workspaces/{workspace_id}`), which removes a service account from a workspace, has a specific authentication requirement. Requests must carry an OAuth access token, and that token must have the `org:admin` scope. Admin API keys are not accepted for this call, so a script that holds only an Admin API key cannot use the endpoint until it obtains a token with that scope.